Quality-critical output with explicit evaluation criteria calls for one agent that produces work and another that checks it, repeating until the result is accepted. A task that breaks down clearly calls for something different: a lead agent that does the planning and hands out pieces to subagents, each finishing after a single bounded task. Anthropic's January 2026 article "Building multi-agent systems: When and how to use them" names the first arrangement generator-verifier and the second orchestrator-subagent.